**Is a sourcing decision in claude-for-manufacturing just "award" or "don't award"?**

There are four outcomes. The selection record, which the `supplier-quote-request` skill in Anthropic's claude-for-manufacturing plugin writes when a buyer states a decision, has a required `decision` field. It is an enum whose values are `award`, `split_award`, `no_award` and `rebid`. The value matters for the rest of the record: the `awarded` list is required when the decision is `award` or `split_award`. The worked example in the plugin's supplier-bid contract, a black oxide sourcing event with sample data, shows the simplest case:

```yaml
decision: award
```